Newfront expanded Claude's role across its insurance platform after Claude succeeded on the company's test of hard benefits questions. The expansion did not make Claude the automatic choice for every job. According to Anthropic's case study, Newfront maintains a flexible approach: it chooses the right AI for each specific challenge and uses Claude for its most complex natural language needs.